A new contracts administrator at a publishing house has been asked to log a vendor agreement and wants to know which details to collect.

The renewal-tracker skill in the commercial-legal plugin, from Anthropic's claude-for-legal GitHub repository, keeps one YAML entry per agreement in its renewal register:

```yaml
- counterparty: "Acme SaaS Inc."
  agreement: "Acme Platform Subscription Agreement"
  signed_date: 2025-06-15
  initial_term_end: 2026-06-15
  current_term_end: 2026-06-15
  renewal_mechanism: "auto-renew annual"
  notice_period_days: 60
  notice_method: "email"
  transit_buffer_days: 0
  cancel_by_calendar: 2026-04-16
  cancel_by_effective: 2026-04-16
  send_by_effective: 2026-04-16
  cancel_by_roll_note: ""
  cancel_by_provenance: "[model calculation — verify against the notice clause]"
  price_on_renewal: "then-current list (uncapped)"
  annual_value: 48000
  business_owner: "jane@company.com"
  clm_id:        "IC-12345"
  docusign_envelope: "abc-123"
  status: "active"
  notes: "Pricing uncapped — revisit before renewal. Alt vendors: X, Y."
```

The `status` field takes one of four values: active, cancelled, renewed or lapsed. The `clm_id` and `docusign_envelope` fields apply if those systems are connected. `send_by_effective` holds the date by which the notice must be sent.